# Ask the platform desk: getting a tool call when `strict` isn't available

**Question.** Our organization uses customer-managed encryption keys. On Claude Fable 5 we sent this from Python to the Messages API:

```python
tool_choice = {"type": "tool", "name": "record_order"}
```

Claude Fable 5.2 rejects it with a 400 error. A colleague at another company fixed the same error with `strict: true`. Should we copy that?

**Answer.** Copy half of it. Forced tool choice, whether `{type: "tool", ...}` or `{type: "any"}`, returns a 400 error on Claude Fable 5.2, and the same rule applies in the move from Claude Mythos 5 to Claude Mythos 5.2. Everyone therefore switches to `auto` and asks for the tool in words:

```python
tool_choice = {"type": "auto"}
```

Your colleague's other step is closed to you. The usual replacement adds `strict: true` so that the call matches the tool's schema, or uses JSON outputs when schema-valid JSON was the only goal. With customer-managed encryption keys, Claude Fable 5.2 offers neither feature. Leave `strict` out and validate the tool input in your own code before acting on it.

Where the instruction goes depends on how much you rely on the call. Ordinarily it belongs in the `user` turn, for instance "Use record_order to save this purchase." If your application requires the call, append a mid-conversation `role: "system"` message after the latest `user` turn. That message should name `record_order`, state that the call is required for this turn, and tell Claude to open its response with it. Check first that your platform supports mid-conversation system messages, since not all do.

For a turn on which no tool may run, `tool_choice: {"type": "none"}` continues to work on Claude Fable 5.2.